**Q: I'm new to this. What does one round of testing look like when Keycloak accepts workload authorization grants from self-hosted Claude Managed Agents? Can I reuse a session?**

You can't: every tool call needs a new session, along with a vault credential that has every scope. Each configuration test then runs the same way:

1. Make the Keycloak change, such as removing a single role from the test agent's user.
2. Have the test agent call a tool, and check the session's deployment log for the expected failure.
3. Undo the change.
4. Make the same call again, which must now work.

The test agent is an agent whose Keycloak user has the role of every scope. The call after the undo also needs its own new session.